Right after a librarian approves an action, the cataloguing tool reports "done" and shows nothing further, although the agent still had records to process. The Go code exits whenever the Claude Managed Agents session goes idle.

Idle does not always mean finished. The Anthropic Go SDK's `BetaManagedAgentsSessionStatusIdleEvent` carries a stop reason, and the value `requires_action` says the session is waiting on the developer's code, for example to answer a paused tool call. In that case the loop has to keep reading. It should leave only for other stop reasons:

```go
// stream comes from client.Beta.Sessions.Events.StreamEvents
events:
for stream.Next() {
    current := stream.Current()
    // answer paused tool calls here
    switch event := current.AsAny().(type) {
    case anthropic.BetaManagedAgentsSessionStatusIdleEvent:
        if event.StopReason.Type != "requires_action" {
            break events
        }
    }
}
```

With that condition, the stream stays open across the approval and the remaining events reach the tool.